# GleanMark: U.S. Trademark Research Inside Claude

GleanMark is a plugin in the Claude marketplace that connects Claude to United States trademark data. Its listing summarizes the plugin in one line: "Live USPTO trademark search, conflict screening, and TTAB and office-action research across 14M records." USPTO refers to the United States Patent and Trademark Office, and TTAB stands for the Trademark Trial and Appeal Board.

The listing describes the underlying data as the U.S. trademark record, and it names three parts. The first is a body of more than 14 million USPTO filings. The second is TTAB proceedings, and the third is the opinions issued by the Board. GleanMark describes Claude's access to all of this material as live.

Four groups are named as the intended users: trademark attorneys, paralegals, brand owners and researchers. They share one plugin, whether the work at hand is screening a name for conflicts, studying an office action or reading through a Board proceeding.

Results come with references. When GleanMark returns an answer, it cites real USPTO serial numbers and registration numbers, and it links back to gleanmark.com. A paralegal who receives a result about a particular mark therefore has both the USPTO identifiers and a link to follow, and an attorney reviewing that work can start from the same numbers.